Role-based access control is the permission model behind Claude Enterprise user management in the Admin API, and its abbreviation, `rbac`, appears in endpoint paths such as `/v1/organizations/rbac_roles` and in scope names such as `read:rbac_groups`. Under this model a group sits between people and custom roles: members belong to groups, and custom roles are attached to groups. For a member whose organization role is `managed`, those attached custom roles are where the permissions come from.